Multiple breakpoints in Claude prompt caching, at most 4 blocks marked with `cache_control` in a Messages API prompt, serve three purposes. They let sections that change at different frequencies be cached separately, such as tools that rarely change next to context that updates daily. They give finer control over exactly what is cached. They also ensure a cache hit when a growing conversation moves its breakpoint 20 or more blocks past the last cache write, provided an earlier request already wrote an entry that the added breakpoint can find.